**Claude Opus 5 vision: strengths and the most economical way to improve it**

Claude Opus 5 is strong on understanding charts, documents and diagrams, and on visually replicating UIs and frontends. Its vision performance peaks when it has tools for iteratively analyzing, cropping and visually verifying its work. Between the two available levers, tool use is more cost-effective than thinking alone.